On a train with no room for a mouse, Elena sees a link in Claude Code's reply that she wants to open, plus a command she wants to highlight. She has been retyping both by hand.

From v2.1.348, Claude Code in fullscreen mode offers a keyboard cursor inside the conversation. With the prompt empty and nothing selected, she presses Shift+Left, which runs `selection:extendLeft` and, under those conditions, shows the cursor. Arrow keys move it, and Shift plus an arrow key selects text. If a selection is already active, Shift+Left extends it one column left instead.

To follow the link, Elena moves the cursor onto it and presses Ctrl+]. That runs `selection:openLink`, which opens the link under this cursor and likewise requires v2.1.348 or later. Both actions belong to the `Scroll` keybinding context, available when fullscreen rendering is enabled.